**Q: How do I make a built-in tool like Bash disappear completely from what Claude sees in my Claude Agent SDK app?**

There are two ways to remove a built-in from Claude's context. The first is to pass the `tools` option with only the built-ins you want, leaving the unwanted one out. For example, `tools: ["Read", "Grep"]` keeps those two, removes every unlisted built-in, and leaves MCP tools unaffected. The second is to list the tool's bare name in `disallowedTools` (TypeScript) or `disallowed_tools` (Python):

```python
from claude_agent_sdk import ClaudeAgentOptions

options = ClaudeAgentOptions(disallowed_tools=["Bash"])
```

The name must be bare. A scoped rule such as `"Bash(rm *)"` keeps the tool in context and only denies matching calls. Leaving a tool out of `allowedTools` doesn't remove it either, since its calls then go through the permission flow.